Each new bucket at a farm-equipment support portal gets a hardening pass: versioning, encryption, blocked public access, cleanup rules. A developer adds the Claude storage bucket to that queue.

The Amazon S3 CloudFormation template for Enterprise Frontier Safeguards (EFS) on Claude Platform already sets these, and the bucket configuration must not be edited afterwards. The bucket has versioning enabled, `BucketOwnerEnforced` object ownership and all public access blocked. Default encryption is `aws:kms`, with a symmetric KMS key that has rotation enabled.

Its lifecycle rules include these:

- Noncurrent versions under `slab/`, `media/`, `safeguards-data/slab/` and `safeguards-data/media/` expire after 3 days.
- Incomplete multipart uploads are aborted after 7 days.
- The daily Parquet inventory reports, under `inventory/` and `safeguards-data/inventory/`, expire after 14 days.

The developer should skip this bucket. Adding an expiry rule or removing a required one fails **Test setup** in the Claude Console or a later check.